**Q: Setting aside reports and file uploads, what tools are left in the AWS Marketplace plugin for Claude?**

Five of its 11 listed tools remain. Three have names about solutions, the word that the plugin's Claude marketplace listing uses for what you look for on AWS Marketplace:

- `search_aws_marketplace_solutions`
- `get_aws_marketplace_solution`
- `get_aws_marketplace_related_solutions`

By name, these cover searching solutions, getting a solution, and getting related solutions. The other two tools are `ask_aws_marketplace` and `delete_aws_marketplace_conversation`, named for asking AWS Marketplace and deleting a conversation. The plugin's remaining six tools are its three report tools and three file tools.